An administrator entered a label's display name to keep Claude out of tagged documents, and listed only the top-level label. Files tagged with the labels nested under it still open.

Two details need correcting in the `sensitivityLabels` array of the `microsoft365` entry in `managedMcpServers`, which configures the Microsoft 365 connector in Claude Desktop on 3P (third-party). Each item requires `labelId`, which is the Purview label's GUID, not its name. A parent label also does not cover its sublabels, so every sublabel needs its own item:

```json
"sensitivityLabels": [
  { "labelId": "<parent label GUID>", "effect": "block" },
  { "labelId": "<sublabel GUID>", "effect": "block" }
]
```

The `effect` field is required too. Its only value is "block", which makes the connector refuse to read or change files and email carrying the label. Older app versions block only files, or nothing.